Each checkpoint of an Access Transparency log is a brief text document carrying a signature from one or more of the log's signing keys. Anthropic publishes a fresh one whenever the organization's transparency log (beta, read through the Compliance API) grows. Its value comes later: a customer who has stored a checkpoint can demand proof that the log as it stands now still contains every entry the checkpoint covered, with the same content and in the same order.